`clear_tool_uses_20250919` is the tool result clearing strategy of context editing, a beta Claude API feature enabled with the header `context-management-2025-06-27`. It clears tool results once the conversation context grows past a threshold that the developer configures. The strategy works best in agentic workflows with heavy tool use, where older outputs such as file contents or search results have no further purpose after Claude has processed them.